The `inline-tools-2026-09-15` beta gives the Claude API an append-only way to redefine a tool under its existing name: append a `tool_addition` that carries the new definition. This matters for preserved thinking, where editing an already-sent description or schema breaks verification of replayed `thinking` blocks. Without the beta, no append-only form expresses a same-name change, so changed text can be offered only under a new tool name.